# Review comments on a rollout plan for Claude Desktop on 3P with Microsoft Foundry

A colleague drafted these notes for deploying Claude Desktop on 3P (third-party) with Microsoft Foundry:

```
1. Traffic goes through our gateway, so skip the resource name.
2. Use inferenceCredentialHelper; this gives per-user identity.
3. Also copy the API key from the portal.
4. Fallback: Entra ID browser flow; enable Allow public client flows for it.
```

**Line 1.** Keep the resource name. The app constructs its endpoint as `<resource-name>.services.ai.azure.com` from the name of the Microsoft Foundry resource created in the Azure portal. Routing through a gateway or proxy that the organization operates is possible, and the resource name is still required in that case.

**Line 2.** A credential helper is a reasonable pick when tooling that obtains a Microsoft Foundry credential already exists. It is an executable that writes the credential to stdout at runtime. The identity claim needs checking, though, since per-user identity depends on what the helper obtains. The plan should state what the tooling returns.

**Line 3.** Obtaining the key is a step for the API-key approach only. If the team switches to that approach, the path in the Microsoft Foundry portal is **Build > Models** with the **New Foundry** toggle on, then the Claude deployment, then the **Key** on the **Details** tab. The key goes in the managed configuration.

**Line 4.** The browser flow (`inferenceFoundryAuthFlow` set to `browser`) finishes sign-in without **Allow public client flows**, so that part can be dropped. It is worth adding that Conditional Access policies blocking the device-code authentication flow do not apply to the browser flow.